**The per-round trace spot-check, builder by builder**

The trace spot-check in `/claude-api hillclimb` examines one recorded conversation after each eval round, and the passing condition depends on the report builder. With the full viewer, the transcript must render as distinct turn cards; a single text blob fails. With the lite report, a linked trace file must be a JSON list of `{role, content}` turns. The full viewer adds a command that flags common trace-format mistakes without rendering:

```
build-report.mjs <flow> --check
```